Submitting an Enterprise Frontier Safeguards (beta) application changes nothing yet about Covered Models: without a data retention exemption already in place, these models, which require data retention, can't be used any other way. A Legacy zero data retention organization that needs them in the meantime can enable 30-day retention for a workspace, accepting that Anthropic retains that workspace's prompts and responses. Plan to revisit the choice later, since approval doesn't turn it off. The place to do so is the Console's Data retention page at https://platform.claude.com/data-controls/retention.